A data engineer writing an approval screen for her Python Agent SDK agent has three buttons in mind: open another folder to Claude, switch to planning, and deny a given tool. She is unsure which values each change needs.

All three are `PermissionUpdate` objects, and the extra fields depend on `type`. Adding, replacing or removing rules uses `rules`, a list of `PermissionRuleValue`, together with `behavior`, which is `"allow"`, `"deny"` or `"ask"`. The `setMode` operation uses `mode`, a `PermissionMode`. Adding or removing directories uses `directories`, a list of strings. Each of these fields is optional and defaults to `None`.

```python
PermissionUpdate(type="addDirectories", directories=["/data/reports"])
PermissionUpdate(type="setMode", mode="plan")
PermissionUpdate(
    type="addRules",
    rules=[PermissionRuleValue(tool_name="Bash")],
    behavior="deny",
)
```